**Can a Claude Code agent or skill carry its own hooks? Also, I thought plugins were stuck with command hooks only.**

Both points changed in Claude Code 2.1.0 (January 7, 2026). Agent frontmatter, the settings block at the top of an agent's file, gained hooks support, so agents could define PreToolUse, PostToolUse and Stop hooks scoped to the agent's lifecycle. Skill and slash command frontmatter gained hooks support too. Your belief about plugins was true earlier: previously only command hooks were supported, but 2.1.0 added prompt and agent hook types from plugins. The release also added one more piece of hook config:

```yaml
once: true
```